**`./setup.sh --restart` didn't fix my Agent Battle relay registration. What's left to try?**

The `cwc-fix` command in anthropics/cwc-workshops offers a "nuclear option": a fresh clone in a new directory. Stop the old stack before cloning:

```bash
./setup.sh --stop
cd ~ && git clone https://github.com/anthropics/cwc-workshops cwc-fresh
cd cwc-fresh/agent-battle
```

Then re-export the three environment variables and run `./setup.sh` in the new directory. The command reports that a fresh clone has resolved at least one relay-registration failure that was otherwise undiagnosable, with the symptoms "clean socket open, instant 1006, server never sees the message".